Three people on a recipe-app team describe the model that they want for a meal-planning chat. The designer says "something balanced," the founder says "the cheapest Sonnet," and the engineer says "whatever the newest Sonnet is." It sounds like a disagreement that needs a meeting.

All three descriptions point to one Claude API model: Claude Sonnet 5.6, model ID `claude-sonnet-5-6`. It is the model meant by "sonnet" with no version and by "sonnet 5.6", and it is the "balanced" choice. It also answers any request that picks a Sonnet by attribute, whether "newest", "latest" or "cheapest". The engineer therefore has no reason to reach for an older Sonnet release because the founder mentioned cost, and sets the chat feature's model to `claude-sonnet-5-6`.